**Service account keys: what ends them and what doesn't**

A service account key acts as a service account, a non-human identity on Claude Platform whose ID starts with `svac_`. The key depends on that account and not on the person who created the key. Removing the creator from the organization leaves the key working. Archiving the service account is different: the key stops working at that point.